A developer at a museum-ticketing vendor is designing an importer for Anthropic's eligibility list, the file used to check which end customers (client companies) can get zero data retention (ZDR). The first draft merges each new file into the old one as a patch and assumes one domain per row.

Both assumptions are wrong. Every version is one complete CSV file with its own ID, which starts with `elst_`. The file has a header row and two columns, `legal_name` and `domains`. Semicolons separate a company's domains, and some companies have none. With made-up rows, the shape is:

```text
legal_name,domains
Example One Ltd,example.com;example.org
Example Two Inc,
```

The list changes over time, so the importer should check previously unmatched end customers again whenever a new version appears.